**Task budget is set on our overnight Claude job. Guaranteed to end?**

No guarantee comes with it. A task budget is a signal, a count that the model can see and pace itself to, and nothing enforces a signal. The same holds for a last-call message and for the elapsed time shown to Claude. When a call stalls, a signal alone doesn't hold. What ends a task from the outside is a stop: `max_tokens`, enforced by the Claude API on one response, or a cap on calls or a task timeout, both enforced by your code. Keep the budget and add a stop beside it, set above what healthy tasks need. The two kinds work best together, because a stop alone ends the task with no answer.